Deal Desk is workshop sample code in Anthropic's GitHub repository anthropics/cwc-workshops, in the `production-ready-agent` folder. It is a chat-first UI over a multi-agent research team for mergers and acquisitions (M&A), built on the Claude Managed Agents API. A coordinator agent delegates to four research sub-agents in parallel and produces a graded investment thesis. The code is not maintained and does not accept contributions, and every company and financial figure in it is fictitious.